The front desk of a small veterinary clinic runs on an older Mac with macOS 13. The office manager wants Claude to look at the screen and work in the scheduling app for her, but Claude Desktop won't let her turn that on.

What she wants is computer use, and her operating system is too old for it. Claude Desktop v2.19675.0 (2026-10-01) removed computer use on macOS 13 and earlier, where its screenshots could never be taken. It requires macOS 14 or later, so she needs a Mac running at least that version. The same release made the cause easier to find: the Computer use section in Settings now stays visible when computer use is unavailable and explains why.